Legacy ZDR, EFS ZDR and HIPAA readiness do not cover the newer Claude web search versions in their default configuration. The versions affected are `web_search_20260209` and later, because they apply dynamic filtering, the code-based filtering of search results. Web search as a feature is still eligible for Zero Data Retention (ZDR), subject to restrictions for Covered Models. The switch that disables dynamic filtering is the tool's `allowed_callers` field, written as `"allowed_callers": ["direct"]`.